tres-report-analyzer is a skill in the TRES Finance plugin for Claude Code, kept in the GitHub repository anthropics/claude-plugins-community. It takes report exports from TRES Finance in XLSX (Excel) format and produces an automatic findings summary that highlights anomalies, key metrics and action items. The skill states its own goal as saving users hours of manual spreadsheet review, which it aims to do by surfacing anomalies, failed checks, large movements and key metrics.